Context management on the Claude Developer Platform combines context editing, which clears stale tool content from the context window, with the memory tool, which saves information in files outside it. In the coding use case that Anthropic described on September 29, 2025, context editing clears old file reads and test results, while the memory tool preserves debugging insights and architectural decisions. Anthropic said this lets agents work on large codebases without losing progress.